**Q: What does Anthropic's recommended timing text actually tell a coding agent about the advisor tool?**

The timing block for the beta advisor tool (`advisor_20260301`) introduces `advisor` as a tool backed by a stronger reviewer model. It takes no parameters, and the conversation history is forwarded automatically.

The block then separates two kinds of activity. Orientation, such as finding files or fetching a source, may come first. Substantive work waits for a call:

```text
Orientation is not substantive work. Writing, editing, and declaring an answer are.
```

It also asks the executor, the model doing the task, to call when stuck (recurring errors, an approach that isn't converging, results that don't fit), when considering a change of approach, and when it believes the task is complete.